An email-triage assistant depends on prompt caching to keep costs down. Its tool results are tiny, often one subject line, and the developer worries that dropping a few of them frees almost no space while forcing the cached prompt to be rewritten.

The concern is valid: tool result clearing (`clear_tool_uses_20250919`, part of Claude API context editing, beta header `context-management-2025-06-27`) invalidates cached prompt prefixes whenever it clears content. The `clear_at_least` option addresses this. It sets a minimum number of tokens to clear each time the strategy activates, and when the API can't reach that amount, the strategy isn't applied at all. No minimum is set by default.

```python
{
    "type": "clear_tool_uses_20250919",
    "clear_at_least": {"type": "input_tokens", "value": 5000},
}
```

With this entry in `context_management["edits"]`, the cache is broken only when at least 5,000 tokens are freed. Each clearing still incurs cache write costs.